**Miro connector: board and context tools**

The Miro connector, which connects Claude to Miro boards, has three tools whose names begin with `board_` and two whose names begin with `context_`:

```
board_list_items
board_create
board_search_boards
context_explore
context_get
```

These five are among the 24 tools named on the connector's claude.com marketplace listing. The other tools carry diagram, doc, image, table, code widget and comment prefixes.